The Better Stack plugin for Claude, which connects Claude to Better Stack Uptime and Telemetry data, includes incident tools among those named on its Claude plugin marketplace page. They include `acknowledge_incident`, `create_incident`, `create_incident_comment` and `available_incident_escalation_policies`. Incidents are one of the five areas that the plugin's description covers, alongside logs, metrics, dashboards and uptime.